Stakeholders who need a short account of an incident can be given an executive summary produced by the Rootly plugin for Claude. That summary covers the incident's key details, its impact, its timeline and its current status, and it is meant to be concise. Within Rootly's incident management plugin on the Claude marketplace, the tool that generates this stakeholder document is `brief`.